A family office's portfolio manager finds rows in a wallet check where only one side has a number at all, and others that belong to staked or pooled funds. He asks what the grey, blue and purple labels mean.

These badges come from the tres-asset-balance-validation skill in the TRES Finance plugin for Claude Code, which compares TRES Finance with DeBank:

- Missing (grey, `#6b7280`) marks an asset in TRES but not found in DeBank. These are typically spam or airdrop tokens that DeBank filters out.
- Untracked (blue, `#3b82f6`) marks an asset in DeBank but not tracked in TRES, such as tokens on chains not configured in TRES or small dust amounts.
- Position (purple, `#a855f7`) marks a DeFi position token, with or without TRES data.

Missing and Untracked therefore show which system lacks the asset, while Position describes the kind of holding.